Lena manages advertising for a company that sells commercial coffee machines. The Bing bill keeps arriving, sales from it are thin, and she suspects she is paying for clicks from people who were searching for something else.

To track down where the money leaks, she can use `microsoft-search-terms-waste`, a skill included in the Microsoft Ads Skills by PaidSync.ai plugin from the Claude marketplace. It finds wasted spend in a Microsoft Advertising (Bing Ads) account. Among the things it looks for are search terms that cost money and never convert, irrelevant themes grouped by word, and weak syndicated search partner sites. The first two speak directly to Lena's suspicion about mismatched searches, and the third is a place she had not thought to check. The plugin can work from her Microsoft Advertising reports or live through its bundled PaidSync connector.